The IT lead at an animation studio asks for a report with two columns: which Claude product staff used, and what sort of app they used it in. A developer had planned to guess both from message text.

Inference hooks, available only to Claude Enterprise organizations, already send this. Each frame posted to the studio's AI security server (the HTTPS service that returns allow or deny verdicts) has a `source` object:

```json
"source": {
  "application": "claude-ai",
  "client": "web"
}
```

`application` names the Claude product, and `client` names the kind of app. They are separate because one product can run in several kinds of app: Claude Code can be used in a command-line tool or a desktop app. The fields suit a report, but they are advisory. Anthropic doesn't verify what an app says about itself, so they are not a trust boundary.